Keyboard input in Anthropic's Browser Automation Demo (`browser-use-demo` in the claude-quickstarts repository) covers three needs, each with a counterpart in computer use. Holding a key for a period needs text and a duration, and is done with `hold_key`. Pressing a single key or a combination needs text and is done with `key`. Entering text at the cursor position needs the text itself and is done with `type`.